A project assistant that keeps track of last week's decisions, or a support agent that knows what problems a customer raised before, needs state that outlasts a single conversation. The Claude API supplies this through one entry in the `tools` array:

```json
{
  "tools": [{ "type": "memory_20250818", "name": "memory" }]
}
```

Whatever other tools the agent uses are listed in that same array. The entry with type `memory_20250818` is the memory tool, the basis of the long-running agent pattern.